**Making a broken hook stop the action**

Picture a Claude Code hook that scans each commit for secrets, and a moment when the scanner is unavailable. You would rather have the commit blocked than see it pass without a scan. To get that behavior when an enforcing `command`, `http` or `mcp_tool` hook crashes or times out, add `onFailure: "block"` to it. The option is for events such as `PreToolUse`, the event that runs ahead of a tool call.